**Questions new administrators ask about Claude workspace geo**

*What does workspace geo control?*
In Claude Platform data residency, workspace geo decides where data is stored at rest and where endpoint processing, such as image transcoding and code execution, takes place. It is independent of inference geo, which decides where the model itself runs.

*Where do I set it?*
You set it while creating a workspace in the Claude Console. Open the Workspaces page at `platform.claude.com/settings/workspaces` and click **Create workspace**. The Console takes you to `platform.claude.com/settings/workspaces/new`, where you type a name, confirm what the **Workspace geo** field shows, and click **Create workspace** to finish.

*Which values can I pick?*
There is one at present: `"us"`.

*Can I edit it on a workspace that already exists?*
No. The value is fixed at creation and stays that way for the life of the workspace.

*I use Claude Models on Google Cloud (Anthropic managed) and see no Workspace geo field. Is something broken?*
Nothing is broken. Workspace geo isn't configurable on that platform, so the Claude Console omits the field. Each workspace there has `"us"` as its workspace geo.

*How does Claude Platform on AWS handle it?*
You can't configure workspace geo there either. Claude Managed Agents sessions on Claude Platform on AWS run with an effective workspace geo of `"us"`, the same single value that is currently offered.